**Q: Pipeline's green but fewer tests ran than last time. Per the On-Call Kit example, that points at filtering rather than at the tests themselves, yes?**

That matches what the example says. The silent-skip check in `test-failures.md`, the fictional worked-example triage reference in Anthropic's On-Call Kit, applies when the report is "tests not running". The method is to diff the set of tests executed on the last good build against the set executed on the current build. The file states the reading directly: "A shrinking executed-set with a green pipeline is a skip/filter bug, not a test bug." This is the third of its four first checks, coming after scoping the failure rate and building a timeline of recent changes.